**How many fallback state objects does a Claude chat app need?**

One per conversation is the usual count. Take a chat service with many separate users. If all of them shared one record of the handover, a refusal in one chat would move every other chat to the fallback entry too. That wider sharing is right only for a set of requests that ought to switch models together. The record in question is `BetaFallbackState`, used by the client-side refusal fallback middleware (beta) that Anthropic ships in the Python, TypeScript, C#, Go, Java, PHP, and Ruby SDKs.